# Form specification: validation and error text for a Claude Tag settings screen

This specification covers an internal web form that saves channel settings through the Claude Tag API (beta; Claude Enterprise organizations only).

## Field checks before submitting

| Field | Check | Help text |
| --- | --- | --- |
| `instructions` | At most 8,192 characters once leading and trailing white space is trimmed | "Claude reads this in every session. A Bundle's instructions are separate from this field." |
| `model` | At most 128 characters | "Enter a model ID or a model line such as `opus` that our organization can use with Claude Tag. It becomes the default for running sessions too." |
| `environment_id` | Begins with `env_` or `ccpool_` | "Choose where sessions run: an active environment or a self-hosted runner pool." |

When no level (channel, workspace or Slack defaults) sets a model, display "Product default model" for the `null` value. Flag restricted pools in the picker, since separate rules govern them.

## Messages after the API responds

- **`400` for an archived environment:** "That environment is archived. Pick an active one."
- **`404` for the environment:** "Our organization has no environment or pool with that ID."
- **Any refused value:** "None of your settings were saved." A single refusal blocks every setting in the request, so the form must keep all edits on screen, including the valid ones.
- **Refused value during Set Up Slack Channel:** "The channel is set up, but its settings were not saved." The setup isn't undone, so offer a corrected update.
- **`409` conflict:** "Another change was made at the same time. Your settings were probably not saved." Keep the word "probably": a `409` usually means nothing was stored, which isn't a guarantee. Reload the channel and show its current values.